Brew-day plans at a craft brewery are drafted by an agent at 4 a.m., hours before the head brewer arrives. Now and then the agent stops and wants a go-ahead, and the developer wonders what the C# service should say to it. In Claude Managed Agents (beta), a tool call can pause for approval under the `auto` permission policy, and the client answers using an approval function that the developer writes, here `Approve`. That function either asks a person or applies the developer's own rule. For a run that nobody is watching, it should deny. Allowing every paused call is never acceptable.

```csharp
bool Approve(string name, IReadOnlyDictionary<string, JsonElement> input)
{
    if (!brewerOnShift) return false;   // unattended: deny
    return AskBrewer(name, input);      // your own prompt
}
```

The service sends the outcome as a `BetaManagedAgentsUserToolConfirmationEventParams` with `Result` set to `"allow"` or `"deny"`.